# Checklist: using Claude voice mode away from home

Voice mode is the beta feature for spoken conversations with Claude. It is available on every plan and is built to work best from a phone. These checks cover a conversation on Claude Mobile (iOS or Android) while you're out.

**Before leaving**
- [ ] The device has enough battery. Voice processing draws more power than text, and battery level is one of the things to check when responses sound choppy.
- [ ] Apps that might use significant system resources are closed.

**When you start talking**
- [ ] The listening mode fits the place. Hands-free mode, where Claude listens continuously, works best when Claude can detect only one voice in a quiet space. On a busy street or in a crowded room, switch to push-to-talk, holding a button while you speak and releasing it afterward.

**If Claude's voice turns choppy or cuts out**
- [ ] The internet connection is stable, which is the condition under which voice mode works best.
- [ ] The battery and other running apps have been checked again.

**If Claude stops responding altogether**
- [ ] You haven't reached your usage limits. Voice conversations count toward the regular limits of your subscription plan.
- [ ] You have tried leaving voice mode and re-entering it.
- [ ] The internet connection is still stable.

An unstable connection is worth checking for both choppy audio and silence from Claude. Usage limits and re-entering voice mode belong to the case where Claude has stopped responding.